`version()` and `updatedAt()` are accessors on each entry in the version list of a Claude Managed Agents agent, as returned by the Java SDK's beta API. The first identifies the version, and the second tells when it was updated. The entries come from `client.beta().agents().versions().list(agent.id())`, iterated with `autoPager()`, and the two values can be printed on one line per entry.

```java
for (var version : client.beta().agents().versions().list(agent.id()).autoPager()) {
    System.out.println("Version " + version.version() + ": " + version.updatedAt());
}
```